**Where in the Claude API do the organization endpoints for Claude Code managed settings live?**

They sit under one path prefix, `/v1/organizations/claude_code/managed_settings/`, among the Claude API's beta organization endpoints. Three resources hang off that prefix:

```
/v1/organizations/claude_code/managed_settings/configuration
/v1/organizations/claude_code/managed_settings/rbac_groups
/v1/organizations/claude_code/managed_settings/rbac_group_default
```

The `configuration` resource holds the organization's managed settings mode and its RBAC Group order. Under `rbac_groups` are the Claude Code managed settings that belong to individual RBAC Groups, each addressed by an `rbac_group_id`. The third, `rbac_group_default`, holds the default settings, which in `rbac_groups` mode go to members who belong to no RBAC Group in `rbac_group_order`. These endpoints are in beta.